The `default` segment in a Claude Managed Agents trace link stands for the Default workspace. It is correct only when the API key belongs to that workspace. For a key in any other workspace, the segment is replaced with that workspace's ID. The rest of the link ends in the session ID, which Ruby can interpolate from the object that `client.beta.sessions.create` returned.

```ruby
# API key in the Default workspace
puts "Trace: https://platform.claude.com/workspaces/default/agents/sessions/#{session.id}"
```